**My nightly job compares the Access Transparency log with the checkpoint it saved earlier. What happens on quiet nights, or if the saved one covered nothing?**

Both situations have a defined answer in the transparency log (beta, Compliance API). A checkpoint is the log's signed commitment to its entries, and it carries the tree size.

On a night with no growth, your `from` equals the latest checkpoint's tree size, and `GET /v1/compliance/transparency_log/consistency` returns the empty proof. Your job should expect that result.

When the saved checkpoint has tree size 0, skip the call. Every log extends the empty log, so no consistency proof is needed, and you adopt the latest checkpoint directly. Sending `from=0` would return `400`, since the minimum is 1.